Claude Sonnet 4.5 is retired on Anthropic-operated platforms. Partner-operated platforms set their own retirement schedules, so the model's status on a partner platform follows that partner's timeline. Claude Sonnet 4.5 is one of two models with context awareness, the ability to track remaining context window space; the other is Claude Haiku 4.5.